Suppose the final message in a Claude conversation arrives on March 1 at 3PM UTC, and the Enterprise organization keeps chats for 30 days. Deletion happens on March 31 at midnight UTC, not at 3PM. The timing comes from a fixed rule in the Enterprise plan's custom data retention controls: scheduled deletions run at midnight UTC on the scheduled day, and they are permanent.